**Worked example: researching a stock with Twelve Data in Claude**

A quant researcher has added Twelve Data, a market data connector from the Claude marketplace, and wants to pick a stock and study it. Each request below falls within the connector's stated capabilities.

*First request: narrow the field.* The researcher asks for stocks on one particular exchange. Twelve Data can search instruments and filter by exchange, type or country, so this request uses two of the three filters.

*Second request: see what is moving.* Market movers are among the things the connector monitors, and `get_market_movers` is one of its 24 tools.

*Third request: look at prices.* The other price and market data tools are `get_price`, `get_quote`, `get_time_series`, `get_technical_indicator`, `get_earliest_timestamp`, `get_market_state`, `get_market_cap` and `currency_conversion`.

*Fourth request: compute indicators.* A technical indicator is a calculation applied to trading data. The researcher asks for RSI and MACD on the chosen stock. Both belong to the 100+ indicators that the connector can calculate, a set that also includes Bollinger Bands, EMA, SMA, ATR, Stochastic, Ichimoku, SuperTrend and VWAP.

*Fifth request: check events.* To finish, the researcher asks about the stock's earnings calendar, dividends and splits, all of which Twelve Data can monitor. IPO calendars are covered too, though this session does not need them.